While porting a C# genealogy research assistant to v13 of the Anthropic C# SDK, a developer searches for every `.Type` and rewrites it to use an enum. Some rewritten lines fail, and a line reading `.Command` that the search missed fails too.

The v13 change from `JsonElement` to `ApiEnum<string, T>` follows the kind of class, not the property name. It applies to the property that tells a union's variants apart, where a union is a class holding one of several variants. Most unions use `Type`, but a few use `Name` or `Command`. `BetaMemoryTool20250818Command.Command` is one example, and it changes in the same way.

Variant classes, the individual members of a union, are untouched. `TextBlock.Type` is still a `JsonElement`. The developer should revert the edits on variant classes and add `Name` and `Command` on unions to the search.